A platform engineer named Tomás already uses Claude Code hooks to write a line to a database whenever a tool runs. He also ships Claude Code's OpenTelemetry events to his log backend. To connect the two datasets, he has been matching rows by timestamp, which breaks whenever two tool calls land close together.

A shared key already exists. Each `claude_code.tool_result` event, which Claude Code logs when a tool completes execution, carries a `tool_use_id` attribute that uniquely identifies that one invocation. It is the same `tool_use_id` that Claude Code passes to hooks. Tomás only needs to store that value from his hook in the database row and then join his table to the OpenTelemetry events on it. Every hook record then lines up with the event for exactly the same tool call, along with its duration and success status.